`OTEL_EXPORTER_OTLP_PROTOCOL` sets the protocol (`grpc`, `http/json`, or `http/protobuf`) that Claude Code's OTLP exporter uses to send OpenTelemetry data, and a per-signal override such as `OTEL_EXPORTER_OTLP_METRICS_PROTOCOL` can replace it for one signal. The protocol in effect for a signal also decides how you configure client certificates for mTLS (mutual TLS): the HTTP protocols read one set of variables and `grpc` reads another. Metrics, logs, and traces (beta) all follow the same configuration. One exception applies: sessions that export to the Enterprise Admin Console's collector always use the HTTP set.